**Q: I uploaded our in-house extension, but people on managed laptops can't install it in Claude Desktop. Could IT's policies be in the way?**

They could, so check three device keys, the settings that a device management tool installs on each computer. For members to install a desktop extension your Team or Enterprise organization uploaded:

* `isDesktopExtensionEnabled` must not be set to `false`.
* `isDesktopExtensionDirectoryEnabled` must not be set to `false`, since that blocks directory installs, your uploads included.
* If `isDesktopExtensionSignatureRequired` is `true`, your extension has to be signed.

A key that turns off extensions or the directory takes priority over your organization settings, so you can't fix those two from the admin page. If your allowlist is on, also confirm that the extension is on it.